Admin permissions in a Claude Enterprise custom role give members access to specific administrative areas, such as billing, identity, or privacy, without making those members Owners. One permission, named Owner access, goes further and lets a custom role grant all of an Owner's admin permissions. As with everything in a custom role, these permissions affect only members whose role is set to "Custom."